**Q: From what I understand, a down round in the S&P Global funding-digest table gets a little red label rather than a red cell. Do I have that right?**

You do. The funding-digest skill in the S&P Global plugin (anthropics/financial-services repository) allows no colored fills in the cells of its Top Deals table. When a deal is a down round, meaning it priced below the prior valuation, a small red text tag reading "(↓ down)" may appear next to the amount. The table's own styling is monochrome: the header row has a near-black (`1A1A1A`) fill with white text, and the rows beneath it alternate between `F5F5F5` (very light gray) and `FFFFFF` (white).